Nutrient PDF Editor is a plugin listed in the Claude marketplace for working with PDF files directly from Claude. Its listing summarizes it in one line: "View, annotate, fill forms, and redact PDFs directly from Claude." The longer description adds highlighting and reviewing, so the plugin covers six activities in total: viewing, annotating, highlighting, filling in forms, redacting and reviewing PDFs.